**Why the Litigation Plugin Starts With an Interview**

Anthropic's GitHub repository anthropics/claude-for-legal contains a plugin called litigation-legal, and its setup step is a skill named `cold-start-interview`, invoked as `/cold-start-interview`. The skill captures three things about a legal practice: its risk calibration, its dispute landscape and its house style. It records them in a file called the practice profile, which is a CLAUDE.md. Users run it on a fresh install, when they want to set up or redo the profile, or when they need to re-check which integrations are available.

The interview exists because the rest of the plugin depends on that file. Every matter intake, chronology build, brief draft and status rollup reads from the practice profile. According to the skill's own statement of purpose, a missing frame means the plugin makes weaker triage calls and the user has to think from scratch each time. Capturing the frame once avoids that repetition.

An opening stage called Part 0 establishes the user's role, the user's side and the state of integrations. Role is one of in-house, firm associate or solo. Side is plaintiff, defense, both, or varies by matter. Once Part 0 is complete, Claude is told to walk only the sections that match the chosen role.

Side matters for a practical reason. Risk calibration, demand-letter posture, discovery stance and chronology framing all change depending on whether the lawyer is asserting claims or responding to them. The interview therefore asks which side the user mostly represents, and the practice profile stores the answer as a default so that downstream skills do not have to ask on every run.